**`shadow-hairline` in Claude's MCP App style variables**

`shadow-hairline` is one of four shadow tokens that the host client passes to MCP Apps, the interactive interfaces displayed within Claude's conversations. It is a CSS custom property that holds a single drop shadow, with this value:

```css
0 1px 2px 0 rgba(0, 0, 0, 0.05)
```

The color is black at an alpha of 0.05. Unlike `shadow-sm`, `shadow-md`, and `shadow-lg`, it has no second layer.